A pharmacist who manages a hospital formulary has a long list for the week: one medicine is hard to get, another may soon face cheaper competitors, and a third carries a serious safety notice she wants to reread.

The Arca Life Sciences plugin (Arca FDA, Trials & PubMed in the Claude marketplace) covers each item. For supply, it includes drug shortages, the NDC directory and NDC lookup. For competition, it includes the Orange Book, the Purple Book, patents and exclusivity, biosimilars, generic drugs and product-specific guidance. For the safety notice, it includes drug labels, package inserts, prescribing information, boxed warnings and DailyMed. It also covers postmarketing requirements and published evidence on drug interactions. Results cite original sources, and the listing describes them as research material, not medical advice.